**Q: What can I configure when creating the Claude Cookbook's instant compaction chat session, and what are the defaults?**

`InstantCompactingChatSession`, the class in the Claude Cookbook recipe "Session memory compaction" (Anthropic Python SDK), builds a conversation summary called session memory in the background. Its constructor takes a system message and three token thresholds:

```python
def __init__(
    self,
    system_message="You are a helpful assistant",
    context_limit: int = 12000,
    min_tokens_to_init: int = 7500,
    min_tokens_between_updates: int = 2000,
):
```

The `system_message` defaults to "You are a helpful assistant". With the demo defaults, the first summary is triggered at 7500 tokens (`min_tokens_to_init`), an update is triggered after 2000 more tokens (`min_tokens_between_updates`), and the conversation is compacted at 12000 tokens (`context_limit`). These are parameters of the cookbook's own class.